An accountant at a protocol that takes customer deposits fears she must repeat her income and expense mappings for every wallet. Under the tres-erp-rule-suggestions skill of the TRES Finance plugin for Claude Code, she typically does not. These mappings sit in the behavioral layer, the set of ERP rules driven by transaction tags. They have no wallet conditions and apply across all wallets.

Three of the patterns fit her books:

```
tag=PRODUCT DEPOSIT → income_account=<liability account>
tag=PRODUCT REDEMPTION → expense_account=<liability account>
tag=MARKETING/etc. → expense_account=<expense account>
```

PRODUCT stands for the name of the product. A deposit tag sets `income_account` to a liability account, a redemption tag sets `expense_account` to a liability account, and an expense tag such as MARKETING sets `expense_account` to an expense account.